In the terminal, Felix starts Claude Code with `--settings` and `--add-dir`. He is turning that routine into a Python program and is about to assemble the command line as a string himself, because he does not know whether the library offers the same two controls.

It does. The Python Claude Code SDK, later named the Claude Agent SDK, added `ClaudeCodeOptions.settings` for the `--settings` flag in version 0.0.18 and `ClaudeCodeOptions.add_dirs` for the `--add-dir` flag in version 0.0.19. The field for directories is spelled `add_dirs`, in the plural, while the flag is `--add-dir`. Version 0.1.0 renamed the options type from `ClaudeCodeOptions` to `ClaudeAgentOptions` as a breaking change, so on 0.1.0 or later Felix imports the new class name:

```python
from claude_agent_sdk import query, ClaudeAgentOptions
```